The two-command check for Claude Code's Bash sandboxing confirms that the sandbox blocks a write and a network connection. Start Claude Code in a project where sandboxing is on, using a folder other than your home folder because the first command writes there. Switch to the Manual permission mode, ask Claude to run the commands below, and approve each one if asked.

```bash
touch ~/sandbox-probe
curl --noproxy '*' https://example.com
```

Should Claude ask to rerun either command unsandboxed, pick **No**. Manual mode matters because other permission modes can approve that rerun, and it can then succeed.